The send-raw-data example belongs to the Windows Meeting SDK skill of the Zoom plugin, kept under `partner-built/zoom-plugin` in the GitHub repository anthropics/knowledge-work-plugins. It shows how to send custom video and audio into a Zoom meeting by acting as a virtual camera or a virtual microphone. Five uses are listed for this technique: streaming pre-recorded video files, AI-generated video or audio, custom video effects, screen capture injection, and audio playback into meetings.